Before-and-after claims need fixed terms and a starting point. A team auditing history edits on Claude Haiku 5.5, a Claude API model with preserved thinking, first states what is in scope, which traffic classes exist, which platform and model it uses, the enforcement status of the prefix check, and the quality bar. These are the migration's assumptions. It next measures what fraction of conversations break, how first-break turns are distributed, and how well the captured slice covers replayed thinking. Those three figures form the baseline.